# User Profiles in the Anthropic Java SDK, September to October 2026

User Profiles is a Claude API resource whose support in the Anthropic Java SDK grew across four releases in the range from 2.63.0 to 3.1.0. Knowing the sequence explains why code written against one version may not compile against an older one.

The first of these steps concerned workspaces. Version 2.63.0, dated 2026-09-15, added a `workspace_id` parameter to the user profiles methods. It also introduced enum types for the data-residency geo fields of workspaces.

General availability came five weeks later. On 2026-10-20, version 2.74.0 made User Profiles generally available. That release was busy on the administrative side as well: it added workspace rate-limit updates to the Admin API and put `data_refreshed_at` and `has_more` on analytics report pages.

Enforcement was then added in two parts, one day apart. Version 2.75.0, also released on 2026-10-20, added user profile enforcement events together with organization webhook endpoints. Version 3.1.0, released on 2026-10-21, added enforcement status, enforcement actions and a filter to user profiles. Its other feature, GraalVM native image support in the client, is unrelated to profiles.

The split has a practical effect on version choice:

- Passing `workspace_id` to user profiles methods needs 2.63.0.
- Relying on the generally available resource needs 2.74.0.
- Handling enforcement events needs 2.75.0, the last 2.x release before 3.0.0.
- Working with enforcement status, actions or the filter needs 3.1.0.